Before digging deeply into a broken Zoom Contact Center integration on iOS, a developer can work through a short preflight checklist. That checklist is recommended as an operational convention, and the skill does not require it as a file, since the skill is entered through `SKILL.md`. It ships with the partner-built Zoom plugin for Claude in Anthropic's anthropics/knowledge-work-plugins GitHub repository, at `skills/contact-center/ios/RUNBOOK.md`, under the title "Contact Center iOS 5-Minute Preflight Runbook".